"A brief that is all pending rows is still the deliverable; a question with no brief behind it is a stall." So when every alts read (iCapital, Addepar and CAIS) comes back `NOT CONNECTED`, the brief is written at once, with a single row of "— pending [source]" cells, no invented fund or figure, and flags that list their missing inputs. The advisor can upload a PDF/CSV statement or paste positions, which prompts a fresh pass over the same brief. Anthropic's Claude for Financial Advisors plugin calls this the Connector Placeholder Convention, in its `/alts-brief` skill.